An organization on a Claude Enterprise plan that needs to understand how its usage gets measured and how it shows up on invoices has a dedicated resource for that question. Metering and invoicing on the Enterprise plan are covered in the Enterprise billing overview, which Claude Academy links from its page on deploying Claude Code across an organization.